An engineer on a recipe-costing tool for bakeries added the team's AWS key in the Claude Console yesterday and marked the ticket done. A reviewer points out that the production workspace on Claude Platform on AWS was never connected to it.

Registering an AWS KMS key and attaching it to a workspace are separate steps. Both happen on the Claude Console's Data retention page, `platform.claude.com/data-controls/retention`, and the dropdown menu at the top decides which step is on screen.

1. With **Organization** selected in the dropdown, the **Encryption keys** section appears. Registering a key there needs the Admin role.
2. To attach the registered key, select the workspace in the same dropdown, then select the key under **Encryption key**.

The engineer had finished only the first step. He switches the dropdown to the production workspace and picks the key.